One murder-mystery dinner script, two different prices on the same request: that is what the owner of a party-kit shop found in her cost sheet. Her generator starts on `claude-fable-5-1`, which in this case stopped and declined halfway through a scene, and a backup model finished the job. She suspected a switching fee.

No such fee exists. Server-side fallback, the Claude Platform feature that retries a refused request on another model, carries no extra charge. It bills each attempt at the prices of the model that ran that attempt. An attempt that declines partway through its output is billed, and so is the attempt that answers, so her single request was priced at two models' rates.

To reproduce the bill, she prices each entry in `usage.iterations` by its `model`. The feature is in beta (header `server-side-fallback-2026-07-01`) on the Claude API and Claude Models on Google Cloud (Anthropic managed).